Beyond its tools for creating, fetching, updating and deleting tickets, the Zoho Desk plugin for Claude lists four more ticket tools: `getTicketsByContact`, `getTicketsMetrics`, `markTicketAsRead` and `getTicketHistory`. As their names indicate, they concern tickets by contact, ticket metrics, marking a ticket as read and a ticket's history. They are MCP tools, part of the plugin's support for automating Zoho Desk customer support workflows.